The 400 error `messages.N.output_config: Extra inputs are not permitted` is tied to per-message effort (beta) for Claude on Amazon Bedrock's `bedrock-runtime` endpoint. It can appear when an InvokeModel request sets `output_config.effort` on a `system` message while a requirement is unmet: the `mid-conversation-output-config-2026-07-01` beta was not sent, or the model does not support per-message effort. In the actual message, `N` is replaced by the index of that `system` message within `messages`.